An NGO's technology lead has a plan for learning software that needs laptops and fast connections, then learns how few families in the target region have either. Rising Academies, which uses Claude in its education tools, faced the same limit. By its account, conventional edtech (education technology) that requires laptops and reliable high-speed internet reaches less than 5% of students in the regions it serves. So it built its tools, the math tutor Rori and the teacher assistant Tari, around basic smartphones and WhatsApp. Shabnam Aggarwal, Chief Technology Officer at Rising Academies, said the approach "meets families where they are, using technology that's already integrated into their daily lives while superpowering it with AI," and added that it can sustain the test of time.